The legacy global routing opt-out was an organization-level Claude Platform setting that restricted every request to US-based infrastructure. Two data residency mechanisms replace it. Per-request control uses the `inference_geo` parameter, set to `"us"` or `"global"` on each API call to Claude 4.6 and later models. Workspace controls use the `default_inference_geo` and `allowed_inference_geos` settings in the Claude Console, which enforce a geo policy across all keys in a workspace.